**If I stop automatic updates for Claude Duet for Mac, members can still update by hand from the menu, can't they?**

They can't. Setting `disableAutoUpdates` to `true` in the Claude Duet for Mac configuration profile (preference domain `com.anthropic.aibo.macOS`) turns automatic updates off, and it turns off Check for Updates along with them. Normally the app downloads updates by itself, and a member can choose Claude Duet > Check for Updates to look for one immediately. With the key set, both routes are closed, so your organization has to deploy new versions itself. The value counts only when the profile enforces it.